For a first-hand account of how Claude Code was developed and which challenges were overcome along the way, Anthropic offers a technical session in which the product's creators tell that story themselves. Anthropic bills it as a behind-the-scenes look, and it also includes demos of Claude Code in action. Boris Cherny, Cat Wu and Cal Rueb, all of Anthropic, are the featured speakers. This on-demand webinar carries the title "Claude Code Live: Origin story, live demos, & best practices."